**Can my error handler tell the two tool-limit cases apart?**

*Writing handling for `tool_use_limit_reached_error` on self-hosted Claude Managed Agents. The error name is the same both ways, so what do I branch on?*

Read the start of the error's message. When it begins with `This turn stopped because 5 model responses`, Claude's replies ran out of room during a tool call. The remedy is to ask for the work in smaller pieces.

The other cause is the fixed limit: the primary thread made 500 tool-calling replies in a row with no answer from a worker (the process that runs tools such as `bash`) or a client between them.

A `user.message` continues the session after this error. If your handler sends it automatically, set a session budget, or spending is unlimited.